A retailer's platform team wants Claude to reach two internal servers, one for inventory and one for returns. A developer pastes each server's full URL, trailing path included, into the settings, and also wants more detailed logs while testing.

In the MCP tunnel stack for Claude Enterprise, `mcp-proxy` is the proxy that connects to MCP servers, and two of its fields cover these needs. The `routes` field is required and has no default. It is a map from a route name to `scheme://host:port` with no path, so the developer must drop everything after the port and give each server its own route name.

The `log_level` field controls logging. It accepts `debug`, `info`, `warn`, or `error`, and defaults to `info`. For testing, the developer can set:

```yaml
log_level: debug
```

On a running install, the developer applies the change after editing either field.